# Briefing: Student Turnover and Claude for Law School Clinics

**Subject.** Claude for Law School Clinics is a plugin in Anthropic's anthropics/claude-for-legal repository. This briefing covers how it deals with students arriving and leaving.

**Background.** The plugin's README counts turnover every semester among the reasons clinics are structurally capacity-constrained. The others are that a supervising professor manages 5–10 students and that each student handles a handful of cases while taking classes. Intake write-up, first drafts, research starting points and status updates consume hours that could be spent advising clients, and the README links this to long waitlists, limited caseloads and people who give up waiting.

**Incoming students.** The `/ramp` command is semester onboarding. It covers clinic procedures, walks through the tool and offers practice exercises, without replacing the professor's orientation.

**Outgoing students.** The `/semester-handoff` command handles offboarding by producing a handoff memo per case for the next cohort. Closing cases is not its job: a case that closes at semester end receives a final `/status internal` memo, an internal case status summary, and is marked closed in the handoff document.

**Access and data.** Before real client matters enter the plugin, the README tells clinics to settle how student turnover affects access to privileged and confidential material. The same decision covers what gets pasted into sessions, where outputs are stored, who has access and how long material is retained. Clinics also confirm the data retention and training policies of their Claude account tier, since guarantees on retention, training use and subprocessor handling differ among Team, Enterprise, Work, Education and individual accounts.